A belief that responsible AI development must win out in the market was the reason Justin Watts, a Distinguished Engineer, gave for saying the company was "rooting for Anthropic." That company picked its partners deliberately for their fit with its ethical standards, and it was widening Claude's integration to finance, planning, program management and similar operational areas. Anthropic's customer story attributes all of this to TELUS.